**A week blocked out for a rewrite that may not be needed**

A real-estate listing service plans to switch from Claude Opus 5.5 to Claude Opus 5.6, and its lead engineer has scheduled a full rewrite of every prompt. One older prompt, for neighborhood summaries, was written for a model that predates Claude Opus 5.5.

The recommended approach is smaller. Prompts that run on Claude Opus 5.5 stay as they are for Claude Opus 5.6. A prompt changes only when the team actually observes a behavior described in the Prompting Claude Opus 5.6 guide, such as replies exceeding a word limit or an agent reading more than its task needs.

The neighborhood-summary prompt is the exception. For prompts written for an earlier model, the engineer reads the Prompting Claude Opus 5.5 guide first, then applies Claude Opus 5.6 patterns where they're needed.